A spreadsheet assistant for small shops answers a string of follow-up questions about one budget. The developer wants as many prompt cache hits as possible, so none of Claude's earlier reasoning should be dropped. She also wants to know how to cap that reasoning if sessions grow.

Both settings live in the `keep` option of `clear_thinking_20251015`, the thinking block clearing strategy of context editing on the Claude API (beta). This option determines how many recent assistant turns retain their thinking blocks. The string `"all"` retains every block, which maximizes cache hits. The object `{"type": "thinking_turns", "value": N}` retains the last N turns, and N must be greater than 0.

Her current request, in the Python SDK:

```python
response = client.beta.messages.create(
    model="claude-opus-5-6",
    max_tokens=16000,
    messages=messages,
    betas=["context-management-2025-06-27"],
    context_management={
        "edits": [{"type": "clear_thinking_20251015", "keep": "all"}]
    },
)
```